Running Terraform with AWS credentials from the wrong account makes the Anthropic provider stop, on both Claude Platform on AWS and Claude Managed Agents on Amazon Bedrock. For Claude Platform on AWS, credentials from the right account must still carry the permissions that the platform's IAM policies describe. The account that the provider compares against is the one you write in `aws_account_id`, for example `"123456789012"`, a required argument when `platform` is `"aws"` or `"bedrock"`.